**Q: The hill-climb report for my Claude app already has a latency column. Can't I pick the winning configuration straight from that?**

Not for a latency goal, since that column is a mean. Configurations should be compared at the percentile you chose for the latency work, and a mean doesn't give you that figure. Compute the percentile yourself from `results.jsonl`, the file of per-case result rows: gather the `latency_s` values for each configuration, calculate the chosen percentile for each, and compare those numbers. Make the decision about which configuration to keep on that computed percentile, and read the report's column only as an average.